A content lead at a software company has heard that AirOps is moving beyond step-by-step workflows toward software that carries out content work on its own. She wants to know whether other companies are already using it and when it was meant to open to everyone.

The product is AirOps' agent runtime, built on Claude and the Claude Agent SDK, a collection of tools for building agents on top of Claude Code. Anthropic's AirOps customer case study described the runtime as in alpha at the time of writing, with customers including Ramp, Carta, Klaviyo, LegalZoom, Xero, Vanta, and AssemblyAI. General availability was planned for May 2026. That date is a plan stated in the case study and does not confirm that the release happened then.